Working on a Mac, a technical writer polishes the messages in a PowerShell script in Anthropic's financial services repository, swapping double hyphens for proper long dashes. Everything looks fine on her screen, yet the repository's check rejects the file.

The CLAUDE.md of anthropics/financial-services says to keep `.ps1` files pure ASCII: "Write `--`, not `—`." The problem is invisible on macOS and fatal on Windows. Windows PowerShell 5.1 reads a `.ps1` without a byte order mark (BOM) in the machine's ANSI code page instead of UTF-8, so an em dash or curly quote becomes garbled text that can include a literal `"` and stop the script from parsing. `check.py` gates the rule by rejecting non-ASCII bytes in a `.ps1` without a UTF-8 BOM. She restores `--` and reruns:

```
python3 scripts/check.py
```